**What does the Python SDK itself trace when I run a Claude Managed Agents session?**

The `anthropic` Python package emits one CLIENT span for each Sessions API request it sends. A typical session produces `anthropic.sessions.create`, `anthropic.sessions.events.stream` and `anthropic.sessions.events.send`.

Each request also carries a `traceparent` header. The Claude API reads that header and attaches its own spans under the SDK's span, which is how server-side turn spans end up in your application's trace next to your handler and database spans. Those API spans go straight to your backend once you add an OTLP destination in the Console, and they exist on the Claude API only. Both the SDK and API halves of OpenTelemetry tracing are in beta, so names and attributes may change.